A contractor porting a tutoring app's backend to Rust finds hand-built requests to `/v1/user_profiles` scattered through the old code. She assumes that edits need a `PUT` or `PATCH` and wants to confirm before rewriting them.

The Anthropic Rust SDK (`anthropic-sdk-rust`) wraps these endpoints in `client.user_profiles()`, and the edit is a `POST`. Three methods return a `UserProfile` when awaited:

- `create(UserProfileCreateParams)` calls `POST /v1/user_profiles`.
- `retrieve(UserProfileRetrieveParams)` calls `GET /v1/user_profiles/{user_profile_id}`.
- `update(UserProfileUpdateParams)` calls `POST /v1/user_profiles/{user_profile_id}`.

Two more finish the set. `list(UserProfileListParams)` calls `GET /v1/user_profiles` and returns `Page<UserProfile>`, and `delete(UserProfileDeleteParams)` calls `DELETE /v1/user_profiles/{user_profile_id}` and returns `DeletedUserProfile`. With the accessor she chooses a method name, and each method maps to its verb and path.